The `token` input of `actions/checkout` is half of the fix when GitHub rules block an `ant apply` workflow from pushing to the default branch. `ant apply` is the `ant` CLI command that syncs Claude API resources with files, and its workflow must push the updated `claude-lock.json` lockfile after each run. Set `token` in the checkout step to a GitHub App's installation token. The other half is on the repository side: add that same GitHub App to the bypass list of the ruleset that forbids direct pushes.